**Writing, reviewing and shipping code with Claude from a terminal**

A developer who wants Claude's help without leaving the terminal has a product built for that purpose. Whether the job at hand is to write code, to review it, or to ship it, the Claude Help Center points to the same tool for all three activities: Claude Code. Someone asking which Anthropic product brings Claude into a terminal for coding work is asking about Claude Code.